A weekly metric for a pirate-adventure chat game counts how many turns the backup model handled in place of Claude Fable 5.2. The script tallies switch markers in the reply content, and it misses some turns while crediting others that nobody answered.

For Claude API requests sent with the beta `fallbacks` parameter, the served-by signal is an entry of type `fallback_message` in `usage.iterations`. It also covers sticky turns, which the fallback model serves with no `fallback` block in `content`. The entry is not sufficient alone, since the fallback model can itself refuse. A `stop_reason` of `"refusal"` on the final response means the whole chain of models refused, so both checks belong together:

```bash
if [ "$(echo "$response" | jq -r '.stop_reason')" != "refusal" ] && \
   echo "$response" | jq -e '[.usage.iterations[]? | select(.type == "fallback_message")] | length > 0' > /dev/null; then
  echo "fallback model served this turn"
fi
```